**Any guidance on external links in a Zoom virtual agent web integration, particularly ones that open new tabs or windows?**

The Zoom plugin, a partner-built Claude plugin in Anthropic's knowledge-work-plugins repository, addresses this under "Third-Party Link Behavior" in the web troubleshooting guide of its virtual-agent skill. It makes two recommendations.

The first applies under a specific condition: when startup triggers external links, avoid fragile `defer` script behavior. The second is a stated preference for explicit handling of flows that use `target="_blank"` or `window.open`. If your integration opens third-party links through either of those mechanisms, the guide's advice is to handle them explicitly.